tres-ledger-link is a skill in the TRES Finance plugin for Claude Code meant for general, ad-hoc filtered views of the TRES Finance ledger that a user describes in plain English. It builds URLs for the ledger's Transactions tab. One of its rules tells Claude never to hand-craft a ledger URL outside the skill and to use the skill whenever the user asks for a ledger, dashboard or filter link.